A sailing club's assistant fetches forecasts through a function that calls a weather provider. When the provider is down, the app crashes to a blank error screen, and members never learn why.

The Claude API lets you pass the failure to Claude. The forecast function is a client tool, run by your code, so you answer the `tool_use` block with a `tool_result` whose `content` is the error message and whose `is_error` flag is `true`:

```json
{
  "role": "user",
  "content": [
    {
      "type": "tool_result",
      "tool_use_id": "toolu_01A09q90qw90lq917835lq9",
      "content": "ConnectionError: the weather service API is not available (HTTP 500)",
      "is_error": true
    }
  ]
}
```

With the message in hand, Claude can call the tool again or tell the member what happened, for example that the weather service is unavailable and to try later.